IFS Nexus Black, which builds AI-powered software for industrial companies, is credited with two results from using Claude in Anthropic's customer story about the company. First, it resolves faults in assets at a plant, at a site or in the field 25% faster. Second, it helps manufacturers move from reactive repairs, made after something has gone wrong, to predictive maintenance.